`claude-mythos-5-2`, which is Claude Mythos 5.2, has a context window of 1M tokens by default, and one request to it can generate as many as 128k output tokens. Claude Fable 5.2, `claude-fable-5-2`, has exactly the same two figures. Token capacity therefore isn't a factor in choosing between the pair, which differ in availability and rate limits.